The integration test for a moving-company quote bot asks the Claude API to summarize the early conversation, sees `stop_reason` equal to `"compaction"`, and passes. A reviewer asks what this proves about the reasoning in the recent turns that were left out of the summary.

It proves nothing about them. With on-demand compaction (beta, `compact-2026-09-04`), the compaction response doesn't report whether thinking in kept turns is still valid. The answer comes from the first request after the compaction block replaces the older messages.

The test should therefore send one more request on a model that runs the preserved-thinking prefix check, such as Claude Fable 5.1: the block, the kept turn, then a new `user` message. It sets `thinking.block_binding.prefix_mismatch_behavior` to `"error"`, which needs the `thinking-binding-controls-2026-08-01` header. A 200 with empty `input_transformations` means the thinking held.